How much has a Claude Managed Agents (beta) session spent against its budget? For a session with a budget set, the Claude Console displays that spend next to the session's metadata, its other details, and its cumulative cost over time. All of this is on the Session tab of the Inspector, the resizable side panel in the session viewer. The panel's remaining four tabs are Events, Tools, Resources, and Threads.